"Can we try it with our encryption key and remove it if we change our minds?" A furniture retailer puts the question to the developer of its room-planning assistant, shortly before its dedicated workspace is created.

The answer is no. For a customer-linked Enterprise Frontier Safeguards (EFS) workspace on Claude Platform, the customer's own key is optional, but attaching one is permanent. Anthropic's record of the key can't be deleted either, even once the workspace is archived and the retailer's user profile is deleted.

If the retailer goes ahead, the developer first confirms that the key's cloud account is the retailer's, because Anthropic doesn't check who owns a key. During the beta, the Anthropic account team should be consulted before registering it. The registered key is then selected in the Claude Console's **Create workspace** dialog or passed as `external_key_id` in the Admin API. Without a key, that field is left out.